**Q: New to Message Batches on the Claude API. What is `custom_id`? Does Anthropic generate it, and could I reuse one value for a group of related requests?**

You supply it yourself. `custom_id` is a developer-provided string ID created for each request in a Message Batch, and it must be unique for each request within that batch. Sharing one value across several related requests in the same batch is therefore not allowed; give them distinct IDs such as `review-1` and `review-2`.

Uniqueness matters when you read the output. Results from `GET /v1/messages/batches/{message_batch_id}/results` may be given out of request order, and each line of the `.jsonl` file includes the `custom_id`, so that string is how you tell which result belongs to which request.